**Comparison: Zoom Phone endpoints that share a scope**

Anthropic's knowledge-work-plugins repository contains a Zoom plugin at `partner-built/zoom-plugin`, and its OAuth skill includes `granular-scopes.md`, a map from Zoom API endpoints to granular OAuth scopes taken from Zoom's developer docs. A Zoom Phone scope has the form `phone:<action>:<resource>:<level>`, where the action is read, write, update or delete. All endpoints in the Phone Devices, Phone Numbers, Phone Plans, Phone Roles and Private Directory groups appear with both the `:admin` and the `:master` level.

The mapping is not always one scope per endpoint. Five pairs of endpoints in these groups share a scope, shown here without the level suffix.

| Shared scope | First endpoint | Second endpoint |
|---|---|---|
| `phone:read:list_devices` | List devices | List Smartphones |
| `phone:read:list_calling_plans` | List plan information | List calling plans |
| `phone:read:list_roles` | List phone roles | List phone role targets |
| `phone:write:role` | Duplicate a phone role | Add phone role targets |
| `phone:delete:role` | Delete a phone role | Delete phone role targets |

Phone Plans has only those two endpoints, so `phone:read:list_calling_plans:admin` or `phone:read:list_calling_plans:master` covers the whole group. Smartphones have no listing scope of their own and fall under `list_devices`.

Role targets never get a resource name either. Listing them falls under `list_roles`, and adding or deleting them falls under `role`. The remaining scopes on the `role` resource each belong to one endpoint: `phone:read:role` for Get role information and `phone:update:role` for Update a phone role.